Before a long proof run, a theoretical physicist has two practical questions. Which model will the many helper agents use, and will each round's questions be answered one after another or together?

The `/math-proof:siege` skill in the math-proof plugin for Claude Code settles both in its rules for the orchestrating session. Claude is told not to pass a `model` to the Agent tool, so the judge, which writes the questions, and the workers, which answer them, run on the session's own model. The model that her session is running is the one that does the mathematics.

A round's batch of questions is called a wave. Claude must launch a whole wave in one message so that the workers run in parallel, and it must never run a subagent in the background.